An administrator at a logistics firm, Hana, is signed in to her Claude Console account when she runs into a question about the firm's use of the Claude API. Her first thought is to open a new tab and search the web for a way to reach Anthropic.

She doesn't need to leave the Claude Console, because it has its own path to Anthropic's Support team. It takes two clicks:

1. She clicks her initials, which appear in the lower left corner of her Claude Console account.
2. She then clicks "Get help."

The initials come first and "Get help" comes second. A Claude API user who is in the Claude Help Center can contact the same Support team with the message icon in the bottom right.